The welcome message of the Claude Slack app, part of Claude Tag, is the introduction Claude posts when a member first opens a direct message with it. Every workspace member who opens that direct message receives it, whether or not they have linked a Claude account. The message suggests public channels that Claude could be added to, and the member can select **Add to channel** on a suggested channel.